**We've maintained a Vaadin codebase for a while and suspect we hand-rolled things the framework already offers. Can the Vaadin Skills plugin for Claude find those, and will it rewrite our code when it does?**

It can look for them, and it won't change your code. The vaadin-usage-review skill in the Vaadin Skills plugin reviews Vaadin code for custom workarounds, meaning places where someone built their own solution although an official Vaadin API or component already exists. What it produces is a report: the skill's description says it reports the workarounds "without editing anything." Replacing a workaround with the official API or component is therefore outside what vaadin-usage-review does.